Curve secp384r1, digest SHA-384, lifetime 1825 days: those three values describe the certificate authority (CA) that an engineer makes by hand for a Claude Enterprise MCP tunnel. Its extensions set `CA:TRUE` with `pathlen:0` and allow the key usages `keyCertSign` and `cRLSign`. One OpenSSL 3 command, run under `umask 077` in a new, empty directory, produces it:

```bash
(umask 077; openssl req -x509 -newkey ec -pkeyopt ec_paramgen_curve:secp384r1 \
  -pkeyopt ec_param_enc:named_curve -nodes -sha384 -days 1825 -keyout ca.key -out ca.crt \
  -config <(printf '%s\n' '[req]' prompt=no distinguished_name=dn x509_extensions=ca \
    '[dn]' 'CN=MCP Tunnel CA' '[ca]' basicConstraints=critical,CA:TRUE,pathlen:0 \
    keyUsage=critical,keyCertSign,cRLSign subjectKeyIdentifier=hash))
```

The resulting `ca.crt` and `ca.key` are the tunnel-only CA for the certificate option called "Your own CA".